**Reviewing a pull request that grants `aws-external-anthropic:*` to our backend engineers. Any side effects for Claude Console access?**

Yes: on Claude Platform on AWS, that wildcard includes `aws-external-anthropic:AssumeConsole`, the permission for signing in to the Claude Console. Those engineers could then select either Console role, Admin or Developer.

The same holds for any IAM statement that allows `AssumeConsole` with no condition on `aws-external-anthropic:Capability`. If the engineers should be held to one role, `AssumeConsole` must be allowed only in a statement conditioned on that key, with the value `admin` or `developer`. Adding a conditioned statement beside the wildcard doesn't narrow anything, because any other statement that allows the action still permits both roles.